**I'm setting up Claude for Intune for our iPhones. Where do I actually create the protection policy?**

You create it in the Microsoft Intune admin center. Select "Apps" in the left navigation panel, choose "Protection" under **Manage apps**, click "+ Create," and pick "iOS/iPadOS." Give the policy a Name on the **Basics** tab and click "Next" to reach **Apps**, where you set **Target policy to** to "Selected apps." Add Claude for Intune there by clicking "+ Select custom apps" and entering its bundle ID, `com.anthropic.claudeforintune`. Then configure the Data protection, Access requirements, and Conditional launch settings as your organization needs. Claude for Intune, the managed version of Claude for iOS, requires an Enterprise plan. Have this policy in place before anyone signs in, because employees without one are signed out right away.